Detecting whether a Managed Agents memory has changed does not require downloading its text. A client of the beta memory store API on Amazon Bedrock can keep two values from an earlier response and compare them with those in a later one. This works even with the `basic` view, which omits the memory's `content`, since the two values are present on every `BetaManagedAgentsMemory` object. They are `content_sha256` and `content_size_bytes`.